**Q: Surely signing out an admin also kills the keys they made? I was going to skip the key cleanup step.**

Keep that step. The beta sign-out request in the Claude Enterprise Admin API, `POST /v1/organizations/users/{user_id}/sign_out`, leaves API keys untouched. They go on working, and that includes Admin API keys the person created.

Stopping an Enterprise Admin API key means deleting it:

1. In claude.ai, open **Organization settings**, then **API** (https://claude.ai/admin-settings/api-access), and delete the key in the **Keys** section.
2. If it doesn't appear there, go to the API keys page of admin.claude.com (https://admin.claude.com/api-keys) and delete it from that list.